**Q: Which model and effort appeared in the picture with the Claude Duet model-choice announcement?**

The image in the December 21, 2026 Claude changelog entry showed the Claude Duet settings with Model set to Opus 5.6 and Effort set to Default. That entry was titled "You can now choose a model and effort level in Claude Duet," and the picture illustrated the two choices it announced, both of which are made in Settings. Opus 5.6 was the model selected in the image, but the changelog also said that the models you see depend on your plan and your organization's settings.